**Always writing, never reading the whole preamble**

Logs from a document Q&A service show tokens written to cache on every Claude API call, yet the tokens read from cache stay below the size of the preamble that all calls share. With top-level `cache_control` in use, this pattern points to a breakpoint sitting behind each request's one-off ending. An explicit marker where the common part finishes corrects it. In the Python SDK, the two counters to compare are these:

```python
response.usage.cache_creation_input_tokens
response.usage.cache_read_input_tokens
```